`betaTool()` in the TypeScript SDK and `@beta_tool` in the Python SDK define tools for the Claude API tool runner (beta), the helper that runs the agentic loop for you. Both accept raw JSON Schema, so neither Zod nor Pydantic is required. The other SDKs with a runner use plain structs, maps or classes. Wanting to avoid a schema library is therefore no reason to write a manual loop.